"Why did we refund forty customers whose slideshows came out fine?" asks the owner of a wedding-photo slideshow business. The cause is an automation that issues a refund whenever an assistant's job shows as ended.

In Claude Managed Agents, a session (one stateful interaction with an agent) gets the status `terminated` when it has ended. The state is irreversible, and the session can no longer be used. It is reached in two ways, though: on completion, or because of an unrecoverable error. The status alone does not say which.

So the automation needs one more step. On seeing `terminated`, it should fetch the session by its ID to tell completion from failure, and refund only in the second case. In both cases, any further work for that customer needs a new session, since a terminated one cannot be resumed.